Fallback credit, a beta of the Claude Messages API (`fallback-credit-2026-07-01`), reprices only the tokens that the refusing model read from its prompt cache. On the retry, those tokens are billed at the read price, while the refusal and the rest of the retry cost what they normally do. For instance, take 100,000 cached tokens and a fallback model with an input price of $5 USD per million tokens. The charge is $0.05 USD with the token and $0.625 USD without. Cache read prices differ by model, so these amounts belong to this example only.